Claude Academy's "AI Fluency: Framework & Foundations" course does not require a paid subscription to complete its activities. Learners do need access to a language model for practice. Those who want to use Claude, Anthropic's AI assistant, can visit claude.ai and create a free account, and other AI chatbots are also allowed.